Whenever a bird-watching guide app looks up recent sightings on the web, its Claude API response shows tokens written to cache at a spot where the developer placed no `cache_control` marker. He opens a bug ticket titled "search breaks caching."

The ticket can be closed. Server tools such as web search automatically insert a 5-minute cache write after tool results when the request already uses caching. The write lands at a position he didn't mark, and it is expected behavior, not an invalidator.

He can see it in `usage.cache_creation`, which divides `cache_creation_input_tokens` by TTL into `ephemeral_5m_input_tokens` and `ephemeral_1h_input_tokens`; the automatic write is a 5-minute one. A separate action does cost cache: toggling web search between requests keeps the tools cache but invalidates the system and messages caches.